An operations analyst is preparing a slide on warehouse layouts. Sorted by total, one layout sits on top by a sliver, smaller than the uncertainty in the scores. He worries that calling it a tie will look indecisive and considers highlighting the top row as the winner.

The trade-study-report skill in the Claude for Manufacturing plugin argues against that. A trade study ranks options by weighted totals, and the noise floor is the level below which the scores' precision cannot separate two results. The skill says a ranked table with two rows that differ inside their own noise floor "is technically ordered and practically meaningless." It adds that presenting such a table as a clean win "is worse than saying it's a toss-up." The skill tells Claude to state explicitly that the options are within noise rather than present a false winner.